**Q: Who actually talks to the MCP server when I use it through Claude's API, my code or Anthropic's?**

With the MCP connector, a beta feature, the Claude Messages API makes the connection. You describe a remote Model Context Protocol (MCP) server in your request, the API connects to it, and Claude gets that server's tools. You don't implement or run a separate MCP client for this.

Keep the scope in mind before you design around it. The MCP specification defines a larger feature set, and the connector currently supports only one part of it: tool calls. If tools are what you need from the server, the connector covers the job without client code on your side.